An engineering team keeps thousands of runbooks and wants Claude to answer questions from them while naming the runbook behind each statement. This is a Retrieval-Augmented Generation (RAG) pattern: the application retrieves relevant text, and the model writes an answer from it. The attribution piece comes from a Claude Platform feature that gives private documents the same citation treatment web search results receive on supported models like claude-sonnet-5-6. That feature is search result content blocks, written with the type `search_result`.